When a safety check triggers an ask response, an application built on the Claude Agent SDK for TypeScript may want to show permission options in its own interface. Version 0.2.49 made this possible for SDK consumers by supplying the data for that situation. The data that the release began populating is called permission suggestions.